Two hours and two business days are the timing limits to remember when you check who at Anthropic has viewed your Claude Platform data. The 2 business days are the longest gap between an access and the arrival of its `anthropic_access` event in the Compliance API Activity Feed. The 2 hours are the window in which recording begins after activation. Both figures apply to Access Transparency.